Halfway through refactoring a payment form, a developer notices red text at the bottom of his Claude Code session: `Auto-update failed · Run claude doctor`. He stops work, runs `claude doctor`, and finds only `Last update attempt: failed (install_failed)` with a date.

He didn't need to stop. The footer line reports that Claude Code attempted to update itself in the background and the new version didn't install. Work can continue with no action at all. The `claude doctor` entry shows when the attempt happened but not why it failed.

The more useful command, run from the shell, is:

```bash
claude update
```

It either completes the update or shows what went wrong. If this install also fails, the error that `claude update` prints is the one to troubleshoot.